Before retiring automated agent jobs, Sofia, a data engineer, wants to keep a record of how each one was configured. She is sketching a table for that history and needs to know which columns the API's reply could fill.

In the Claude API's Managed Agents beta, Archive Deployment (`POST /v1/deployments/{deployment_id}/archive`) replies with a `BetaManagedAgentsDeployment` object, which describes a deployment, a configured instance of an agent. The example response has eighteen top-level fields, which Sofia can group like this:

- Identity: `id`, `name`, `description`, `metadata` and `type`, whose value is `"deployment"`.
- What it runs with: `agent`, `environment_id`, `vault_ids`, `resources`, `async_tools` and `initial_events`.
- Timing and spending: `schedule` and `budget`.
- State: `status`, `paused_reason`, `created_at`, `updated_at` and `archived_at`.

Some values can be null: in the example, both `archived_at` and `paused_reason` are `null`, so her columns for them should allow that.